**Is the RUNBOOK.md in the Zoom plugin's React Native Video SDK skill something the skill needs in order to work? I assumed it was optional.**

You assumed correctly. `RUNBOOK.md`, titled "Video SDK React Native 5-Minute Preflight Runbook", is a recommended operational convention and not a required skill file. The skill's entrypoint is `SKILL.md`. The runbook belongs to the partner-built Zoom plugin for Claude in the anthropics/knowledge-work-plugins repository on GitHub, at `partner-built/zoom-plugin/skills/video-sdk/react-native/RUNBOOK.md`. Its purpose is practical: it is a short checklist to go through before you start deep debugging of a Zoom Video SDK integration written in React Native.